Before retiring an add-on that her marketing team built, Ingrid wants to see how it has been passed around inside their Anthropic organization. So far she has been asking colleagues one at a time in chat.

Plugin shares in the Anthropic TypeScript SDK give her that view for an organization plugin. She calls `list` with the plugin ID and a params object on the SDK client `client`:

```ts
const shares = await client.organization.plugins.shares.list(pluginID, { ...params });
```

The request goes to GET /v1/organizations/plugins/{plugin_id}/shares, and the result is a `PluginSharesPageCursor` containing the plugin's shares. `list` is the only method on `client.organization.plugins.shares`, so Ingrid's script can report on shares but has no method on that resource for adding or removing one.